**Four mistaken beliefs about refusals in Claude Managed Agents**

Each belief below sounds reasonable and leads to faulty handling of refused turns, which Claude Managed Agents reports through the `session.status_idle` event.

**"One field is enough to spot a refusal."** Two fields can carry the marker, `stop_reason.type` and `stop_details.type`, and sometimes just one of them does. Whichever field a developer picks as the single check, a refusal shown only in the other goes unnoticed. A complete check reads the pair.

**"Three idle events with a refusal mean three refused turns."** This doesn't hold for sessions with async tools. There, an idle event that comes later can restate a refusal that an earlier one reported. A dashboard that adds one for every such event can overcount, and a handler that notifies the user each time can notify repeatedly about one refusal. The script and thread rules for async tools cover these repeats.

**"My application always has to request the fallback model itself."** A fallback model is one that takes over a refused request. On self-hosted Claude Managed Agents, model fallback lets your own server make that request on your behalf. The condition matters, because the capability is stated for the self-hosted form of the product.

**"The Messages API refusal schemas describe session events too."** Session events have schemas of their own in the Claude API reference. Their names are `beta_managed_agents_session_refusal` and `beta_managed_agents_session_refusal_stop_details`, and `beta/sessions/events` is where both are found. Types or validators for session events should be written from those two. The `refusal_stop_details` schema on `messages` applies to Messages API responses.